**Q: What stops two Claude Code sessions from pinging each other in a tight loop?**

Throttling in the receiving session. With cross-session messaging, where Claude in one Claude Code session sends text to another, the receiver rate-limits repeated messages per sender and drops identical repeats that arrive within a short window. It also queues at most 50 accepted messages for Claude to read.

This protection doesn't catch every loop. Two sessions on the same machine that answer each other slowly enough to avoid throttling can exchange thousands of messages without a prompt from you, and each delivered message counts toward usage. To stop such an exchange, end one of the sessions or set `crossSessionInbound` to `refuse` so that it stops receiving messages.